William Bondurant, CTO of RAINN (the Rape, Abuse & Incest National Network), offered two pieces of advice to nonprofit leaders adopting AI for mission-critical work. The first is not to let headlines convince them that AI is just about cutting headcount. He warned that a leader who approaches it that way internally will lose the team, and he recommended presenting AI as automation that frees people to do more of what they're trained to do.